The worked example of the cash-flow-snapshot skill, in Anthropic's Small Business plugin, pulls its inputs from two connectors. QuickBooks supplies accounts receivable (AR) aging, which lists each customer's invoice, amount, due date and days outstanding. It also supplies fixed costs as recurring accounts payable (AP): payroll, rent and software subscriptions. PayPal settlements supply each customer's historical payment lag, given as a mean lag, a standard deviation and the number of payments on record.